Near the end of the month, Carlos wants a paid review of a large change, but his company caps what he can spend each month and he isn't sure enough remains. He used to guess, or message his administrator first.

Carlos is on a Team plan, and the command is `/ultrareview` in Claude Code, which shows a cost confirmation. Claude Code 2.1.330 (November 20, 2026) improved that confirmation on Team and Enterprise plans. It says how much of your monthly spend limit is left when that amount is less than a review usually costs.

He types `/ultrareview` and reads the confirmation before accepting. If it states a remaining amount, he has less left than a review usually costs and can decide whether to go ahead. The improvement was reported for Team and Enterprise plans only, and `claude --version` tells him whether he has 2.1.330 or later.